**Q: I'm parsing the Enterprise Frontier Safeguards features on a profile from Claude's User Profiles API. Which keys can show up, and what should I conclude when one is missing or unfamiliar?**

The `features` map of `UserProfileEfsProgram` is keyed by feature:

- `data_retention_exemption`: use of models that normally require data retention, without the data being retained
- `cmek`: customer-managed encryption keys
- `storage`: customer-owned storage

Every feature that your organization may read has a key, whether or not it is approved, so a key's presence does not show approval. A missing key does not mean that the feature is inactive either. Anthropic may add features, so ignore any key you do not recognize.